A newly hired associate counsel inherits a department document listing who may approve what, but he handles some matters a little differently himself. He wonders which version to give the employment-legal plugin from Anthropic's claude-for-legal repository.

Part 2 of the plugin's cold-start interview wants the shared one first. The skill tells Claude to ask for any playbook, escalation matrix or delegation-of-authority policy set at the team or department level, pasted or linked. That document becomes the baseline, and personal overrides are asked about separately.

Claude is also told to ask for a termination checklist, a severance template, an offer-letter template or an existing review-trigger playbook. He can paste the contents or share file paths, and the triggers and escalation points are extracted from them so that he need not describe them. If he says "no," the interview walks through the questions instead.